**My canonicalizer for Claude's Access Transparency log already handles leaf version 0x01. How much changes for 0x02?**

One optional field is added. In the beta transparency log of the Compliance API, leaf version `0x02` keeps the 11 required fields of `0x01` and adds `user_profile_id`, the ID of the user profile under which the accessed or preserved data was created.

When the served event carries it as a string, the canonical JSON has 12 keys. The new key sorts along with the rest and lands between `type` and `workspace_id`, so the end of the JSON looks like this fragment:

```
"type":"anthropic_access","user_profile_id":"uprof_01H7Z9W1CEpdPaGUP2rbg1XD","workspace_id":"wrkspc_01PaGUP2rbg1XDh7Z9W1CEpd"}
```

The entry's first byte is `0x02`. For an event without the field, that byte is the only difference from the `0x01` entry.